**Where can I find the demos Anthropic shows off when a new model comes out? I'd love to try running one myself.**

Look in the `launch-demos/` directory of the GitHub repository anthropics/claude-code-playground. It holds demos shown at model launches, and each one comes with the exact prompt and setup so that readers can reproduce it. The Anthropic DevRel team maintains the repository as a playground of Claude Code setups, skills and demos. It is not an official Anthropic product. Entries are provided as-is, with no support and no guarantee that they still work, so a launch demo may break as Claude Code, the Claude API and the models change.